**Dropdown values that withhold folders in Claude Desktop**

**Off** and **Only continue existing sessions** are the two values of the **Use Remote Control from your phone and other devices** dropdown under which Claude Desktop doesn't offer your folders to other devices for starting new sessions. They differ in one respect: with **Only continue existing sessions**, new Desktop sessions still connect to Remote Control and show up on your other devices, while with **Off** they don't. The dropdown is in **Settings > Code** or **Settings > Claude Code**.